**Where everyday MCP decisions get made**

A routine decision in the Model Context Protocol (MCP) project stays with the lowest level that owns it and gets written down. In practice, a Maintainer decides within their area, a working group's WG Lead within that group's scope, and an interest group's IG Facilitator within theirs. A contributor should take a matter higher only if they are blocked, if the outcome affects the whole project, or if one of the project's documented processes demands it. Taking it higher is called escalation.